While reviewing a colleague's pull request for a desktop meeting tool, Hannah prints the two strings the login code produces and cannot tell whether their sizes are right. The strings belong to PKCE (Proof Key for Code Exchange): the `code_verifier` is the random secret, and the `code_challenge` is derived from it.

According to the Zoom plugin's PKCE guide in Anthropic's knowledge-work-plugins repository, the verifier should be 43 to 128 characters long. A challenge made with the S256 method, the SHA256 hash of the verifier, should be 43 characters long. The verifier therefore has a range, while the S256 challenge has one expected length. The guide checks both in JavaScript:

```javascript
const { code_verifier, code_challenge } = generatePKCE();

console.log('Verifier length:', code_verifier.length); // Should be 43-128
console.log('Challenge length:', code_challenge.length); // Should be 43 for S256
```